Claude Meetings, announced in beta by Anthropic on November 12, 2026, has Claude work live with a team on a video call to build docs, whiteboards or other artifacts, while teammates on the invite refine them. Claude also writes the notes and action items, so no one on the call has to do it.